An HR business partner notices that two managers who both ask for "our standard format" produce different documents, and that "senior" means something different to each of them. Their reference files are scattered across old downloads.

The fix in Claude Cowork is a working folder. For a new-role intake, each manager drags the role spec template, the leveling guide and the team charter into one folder on their machine, then points Cowork at it. A folder might look like this:

```
Hiring / Senior-PM-Growth
  role-spec-template.docx
  leveling-guide-2026.pdf
  growth-team-charter.docx
```

Cowork reads from that folder while it interviews the manager, and it writes the finished spec back to the same place. Because the template and leveling guide sit there, "our standard format" and the level definition carry one meaning for every manager who runs the intake.